A café owner tries to bring his menu styles from claude.ai/design into Claude. The check card says only "Can't move this design system," with no files listed and no explanation, and he's afraid of losing the work when the site shuts.

This sometimes happens on the "Check whether this design system can move to Claude" card in standalone Claude Design. His first step is to click "Download design system," which keeps a copy of its files.

He can click "Check again" later to see whether the result changes. If the design system still can't move, he should contact support. The standalone version closes on December 14, 2026, so he should download the copy now rather than wait for a later check.